A sales-side deal manager is worried that every difference from the company's usual terms will start another round of bargaining and push a signature past quarter end.

Step 5 of the /review-contract skill, in the legal plugin of Anthropic's knowledge-work-plugins repository, classifies each deviation from the organization's playbook in three tiers: GREEN, YELLOW and RED. GREEN means Acceptable. It covers clauses that align with or are better than the standard position, and minor, commercially reasonable variations that do not materially increase risk. The action is "Note for awareness. No negotiation needed." Illustrative examples are a liability cap at 18 months of fees against a 12-month standard (better for the customer), a 2-year mutual NDA term against a 3-year standard, and governing law in a well-established commercial jurisdiction close to the preferred one. The classification is not legal advice and needs qualified legal review.